During a usability session for a pharmacy-supply reorder assistant, a buyer finishes approving payment for Claude usage, lands back in the app, and asks, "Was that it?" The app shows its ordinary dashboard and nothing more.

This is how Linked billing ends its approval. In this beta feature on the Claude API, a customer's Claude organization agrees on Anthropic's page to pay for an app's usage. The final screen lets the person review what the app can do, including the monthly spend cap, and they finish by clicking **Link and authorize**. The browser then goes straight back to the developer's app, and Anthropic shows no confirmation screen in between. Any "You're connected" message that the buyer should see on return has to come from the reorder assistant itself.